A developer at a consulting firm tries a first integration with the Compliance API on Claude Platform. Each endpoint she calls answers 400, so she generates a fresh key, and nothing changes. The error type is `invalid_request_error`, with this message:

```text
Compliance API is not enabled for this organization
```

The key is valid. What is missing is the Compliance API itself, which has not been turned on for the organization or parent organization that the key belongs to. All endpoints give this response until it is enabled. An integration that used to work sees the same error if an administrator later switches the API off.

The fix is to enable the Compliance API and resend the request. One exception exists: a linked Claude Console organization with Enterprise Frontier Safeguards keeps certain endpoints working while its parent's Compliance API is off.